**Which Anthropic headers go on a Bedrock thread stream request?**

*Experienced with the API but new to Managed Agents on Amazon Bedrock. For streaming a session thread's events, what version and beta headers does the endpoint take, and what values should I start from?*

Stream Session Thread Events (`GET /anthropic/v1/sessions/{session_id}/threads/{thread_id}/stream`), in the Managed Agents beta on Amazon Bedrock, accepts two optional headers. `anthropic-version` is a string, and `anthropic-beta` is an array of `AnthropicBeta` values. Anthropic's curl example for this endpoint sends both:

```bash
-H 'anthropic-version: 2026-10-21' \
-H 'anthropic-beta: managed-agents-2026-04-01'
```

Those values are a sensible starting point. The same example also signs the request with AWS SigV4, which is separate from these two headers.